OpenTelemetry destination endpoint URLs and header names, encryption key identifiers, federation rules and issuers, and the arrangement of service accounts and workspaces all end up in one place when Terraform manages them for an Anthropic organization. That place is Terraform state, the plain-text record Terraform maintains. Anyone deciding who may read the state of a configuration built on the beta Anthropic Terraform provider can use this list to see what organization resources expose there.